**Worked example: running the Zoom plugin's `getUsageDashboard()` on January 15**

Suppose a team runs `getUsageDashboard()`, the JavaScript dashboard example in the Zoom plugin's Minutes Calculation for Billing guide (repository anthropics/knowledge-work-plugins), on January 15. The usage figures below are illustrative. A participant-minute is one minute of one participant's time in a Zoom Video SDK session.

Step 1 works out the dates:

```javascript
const now = new Date();
const year = now.getFullYear();
const month = now.getMonth() + 1;
const dayOfMonth = now.getDate();
const daysInMonth = new Date(year, month, 0).getDate();
```

Adding 1 gives a 1-based month, so January is 1, and `daysInMonth` comes out as 31.

Step 2 calls `calculateMonthlyUsage(year, month)`. Say it returns 6,000 participant-minutes. The dashboard reports that total with the period, the session count and a cost from `estimateMonthlyCost()`. It then passes the total, the day of the month and the days in the month to `projectMonthlyUsage()`, which divides usage by days elapsed and multiplies by the month's length. The result is a daily average of 400 and 12,400 projected minutes, reported with a projected cost.

Step 3 finds the previous month, and January requires rolling back a year:

```javascript
const prevMonth = month === 1 ? 12 : month - 1;
const prevYear = month === 1 ? year - 1 : year;
const previousUsage = await calculateMonthlyUsage(prevYear, prevMonth);
```

The lookup therefore targets December of the prior year. Say it returns 10,000.

Step 4 computes the month-over-month change as (current − previous) / previous × 100, formatted with `.toFixed(1) + '%'`. Here (6,000 − 10,000) / 10,000 × 100 yields `-40.0%`. The formula uses the month's usage so far rather than the projected total.